**One payload shape, two small extensions, in Notion blocks**

Text, a color and optional nested blocks are enough to describe five Notion API block types. That shape, `{rich_text, color, children?}`, covers `paragraph`, `bulleted_list_item`, `numbered_list_item`, `toggle` and `quote`, and sub-items in a list are produced by nesting list items. When a `checked` field is added, the block is a `to_do`. When an `icon` is added, given as `{emoji}` or as `{external:{url}}`, the block is a `callout`. Anthropic's notion-api skill, part of claude-tag-plugins, lists these payloads.